Arm 1 is the baseline condition in the three-arm protocol, an A/B/C experiment that validates a Claude API preserved-thinking migration against a project's eval. It represents the harness, meaning the application code that assembles requests, exactly as it stands today. Its value is the score that the eval has already recorded, so no new run is needed. Preserved thinking is the check, on models such as Claude Fable 5.2, that binds each `thinking` block to the conversation preceding it.